**Q: I'm building the endpoint that receives MCP event webhooks. What must it do with each incoming request?**

The non-normative SDK guidance in SEP-3415 (MCP Events extension, created 2026-10-05) lists the webhook receiver's job in five steps. It accepts the incoming POST. It finds the right secret by reading the `X-MCP-Subscription-Id` header value, which identifies the subscription. It verifies the Standard Webhooks signature with that secret. It checks that the timestamp is fresh. Finally, it routes the event to the matching subscription iterator, the stream of events your client code consumes.

The receiver does not have to be the client process itself. It may be a forward proxy that takes the server's POSTs on the client's behalf.